# Troubleshooting a Hand-Written SSE Parser for the Claude API

These entries apply to clients that call the Claude API over raw HTTP and parse the Server-Sent Events (SSE) stream themselves.

**Symptom: JSON parsing fails on some lines.**
The response is not a single JSON document. Every event consists of an `event:` line with a name and a `data:` line with a JSON object. Parse only what follows `data:`. The name appears again as that object's `type`:

```
event: message_stop
data: {"type":"message_stop"}
```

**Symptom: the message id is undefined.**
The id is nested. It arrives in `message_start`, inside the `message` object that holds the metadata: `{"type":"message_start","message":{"id":"msg_...","type":"message",...}}`. Read `message.id` from the parsed data.

**Symptom: the reply text is an empty string.**
The parser is probably reading `content_block_start`. A text block opens empty, as `{"type":"content_block_start","index":0,"content_block":{"type":"text","text":""}}`. Text comes in the delta events that follow, and `{"type":"content_block_stop","index":0}` closes the block. Use `index` to match events to their block.

**Symptom: token usage or the stop reason is missing.**
Both arrive in `message_delta`, the event to read for tracking usage, but at different depths:

```
data: {"type":"message_delta","delta":{"stop_reason":"end_turn"},"usage":{"output_tokens":12}}
```

`stop_reason` lives inside `delta`, while `usage` is a top-level field beside it. Looking for `delta.usage` finds nothing. A parser that quits at `content_block_stop` never sees this event at all.

**Symptom: the reply ends mid-sentence with no closing event.**
An interrupted stream can leave incomplete content. `message_stop` fires once, at the end of a message, so record whether it arrived and treat the text as partial if it did not.